Fourteen days after `created_at` is how late a Security posture activity can become queryable in Anthropic's Compliance API Activity Feed and still be caught by a properly scheduled SIEM (security information and event management) integration. Frequent runs that look back 4 hours do not reach that far. The coverage comes from running the same read loop once per day with the look-back window set to 15 days, a run known as the daily re-read.